Usage credits on paid Claude plans (Pro, Max, and Ultra) pay for use beyond the included limits, and they have no effect on when those limits reset. If the plan has a session limit, it resets every five hours as usual. Weekly limits, including the separate Fable weekly limit on Max and Ultra, reset once a week whether or not credits were spent in the meantime.